**Design note: a cleanup policy for MCP tunnel namespaces**

*Context.* Our team runs Claude Enterprise MCP tunnels on Kubernetes, some installed with Helm and some with `kubectl apply` through Kustomize. Our usual response to a failed install is to remove the namespace and start over. This note makes tunnels an exception.

*Decision.* When a Helm install fails with a hook error, nobody deletes the `mcp-tunnel` Secret or the namespace that holds it. That Secret can contain a certificate authority (CA) that is already on the tunnel.

*Recovery path instead.* Read the log of the setup Job:

```bash
kubectl -n mcp-tunnel logs job/mcp-tunnel-setup
```

Find the message among the documented setup errors, correct the cause, and run setup again. The procedure for running setup again says when `helm uninstall` is appropriate. If the Job's pod never started, run `kubectl -n mcp-tunnel describe pod <pod>` and correct what it names.

*Secret problems during rollouts.* Two statuses of a new pod lead to a Secret:

* `CreateContainerConfigError`: confirm that the value `tunnel.connectTokenSecret` refers to a Secret containing the key `connect-token`.
* `Init:0/1`: if the Secret for the server certificate is absent, or lacks one of its keys, run setup again or create `tunnel-tls` again.

*Scope.* Unless a step states otherwise, Helm commands assume `values.yaml` and the name `mcp-tunnel`. An install that has another install name puts that name wherever `mcp-tunnel` appears in steps and commands. Our Kustomize installs follow the Helm instructions wherever there are none for `kubectl apply`, and the same rule covers Argo CD. Docker Compose installs run their commands in the install's deployment directory. Research preview tunnels are covered only on release 3.0.0 or later.